**Q: Which verification queries are still allowed in escalated `/math-proof:siege` rounds?**

Two kinds, under the Escalation rule that the math-proof plugin's siege skill applies from round ESC_ROUND while the goal has no complete written proof or refutation. The first is the audit rule's goal audits, which include those certifying a goal that was proved and then raised. The second is a single chain check of one PROVED step. The final two rounds loosen this: up to two queries may instead verify, or write up in full, the standing results the final document will present. The judge recognizes those rounds because the brief's opening 'Step: plan round …' line says "one further round" or "the final round". A line with neither phrase means the exception does not apply.